Brex's design system received content guidelines in every component through a project that content designer Andy Reed carried out with Claude Code, Anthropic's agentic coding solution. The work had sat on the backlog indefinitely, and Reed finished it in a few days, pulling guidance from internal style guides, accessibility standards and external best practices. "It would have taken me probably weeks if not months doing it manually," he said. Anthropic's October 2025 article reports that engineers and designers then had the guidelines embedded directly in their tools, which removed constant cross-referencing and reduced errors.